Balancing performance, speed, and cost led one in-house legal platform to make Claude Sonnet the main model behind its customer-facing workflows, while keeping Claude Opus for reasoning tasks that are more complex. Its CEO, Cecilia Ziniti, credited Sonnet with doing well wherever clear explanations and structured reasoning were needed. That platform is GC AI, profiled in an Anthropic customer case study.